Sosa Governor, the SOSA (Supervised, Orchestrated, Secured, Agents) governance plugin for Claude Code, includes three hooks, which are components that run at a set moment. PreToolUse runs before a tool call. PostToolUse runs after a tool call. SessionStart runs when a session starts. The plugin's Claude marketplace listing shows all three under "What's included", alongside the sosa-governor skill.